**How do I actually use the financial ratio calculator skill from the Claude cookbooks? Do I have to name every ratio I want?**

There is no need to name each one. Using the analyzing-financial-statements skill in Anthropic's claude-cookbooks repository takes three steps. First, you provide the financial statement data: the income statement, balance sheet and cash flow. Second, you select ratios, either by specifying the ones to calculate or by using "all", which asks for a comprehensive analysis. The third step is the skill's part: it calculates the ratios and provides industry-standard interpretations of them. The SKILL.md file labels these steps Input Data, Select Ratios and Interpretation.